Volunteers at a food bank keep throwing away email conversations by mistake, so Sam, who builds their inbox tool, wants a discard button paired with an undo button.

The Zoom Mail API has a matching pair of operations for email threads, both sent as `POST`:

```
POST /emails/mailboxes/{email}/threads/{threadId}/trash     # trash_email_thread
POST /emails/mailboxes/{email}/threads/{threadId}/untrash   # untrash_email_thread
```

The first, `trash_email_thread`, moves the specified thread to the TRASH folder. The second, `untrash_email_thread`, moves the thread out of the TRASH folder. Sam wires the discard button to the `trash` path and the undo button to the `untrash` path, passing the same `{email}` and `{threadId}` to each under the base URL `https://api.zoom.us/v2`. Both operations appear under the Threads tag in the Zoom plugin's Mail reference in anthropics/knowledge-work-plugins.